Unlinking is the step that opens the refusal period when a Linked billing customer moves to another Claude organization (Claude Platform OAuth, beta). From that moment, requests that bill the customer are refused. They stay refused until your back end exchanges the code from an approval given for the other organization. The length of the interruption depends on how soon someone there approves, so hold the unlink until a person with the Admin or Billing role in the other organization is ready to approve.